In patent mode, the `/claim-chart` skill of Anthropic's litigation-legal plugin names the evidence that Claude should look for. For an accused product, the listed materials are documentation, manuals, data sheets, source code, teardowns, deposition testimony and expert reports. For prior art, the pin cite (the exact location of the quoted passage) depends on the kind of document: column/line for US patents, paragraph for published applications, and page/figure for non-patent literature (NPL).